**Avoiding stale prices when a round changes the model**

If the model behind a Claude-powered app is swapped during eval hill-climbing (`/claude-api hillclimb`, repeated change-and-rerun rounds), the derived cost has to use the rates of the model that actually answered. Cost is calculated per row from the recorded model name and token usage, so the name has to be reliable. The runner therefore ignores what the config says and records what the API response reports, writing it to the `model` field of each `results.jsonl` row.